**Bringing Claude into pull requests**

A team that wants Claude involved in its pull requests has two named tools for making that connection. One is managed code review, and the other is the GitHub action. Developers who already use Claude Code for single prompts can learn about each of them in the Claude Academy course Claude Code in Action.